Making human expertise count where it matters most, rather than taking humans out of the loop, is the real aim when organizations have AI agents write their code. Understanding this is described as the key to success with agentic coding. The conclusion is Anthropic's, and it closes the discussion of priorities for the coming year in the 2026 Agentic Coding Trends Report.